**What vendor-agreement-review says when research is thin**

The `vendor-agreement-review` skill in Anthropic's claude-for-legal repository gives Claude a set message for thin legal research coverage. It opens: "The search returned [N] results from [tool]. Coverage appears thin for [rule / jurisdiction]." Four options follow:

1. Broaden the search query.
2. Try a different research tool.
3. Search the web, with results tagged `[web search — verify]` and checked against a primary source before relying on them.
4. Flag as unverified and stop.

The message closes by asking, "Which would you like?"